`MAX_IDLE_SECONDS` is how long Anthropic's Python async tool loop for the Claude Messages API waits for a background call after Claude ends its turn. If no call finishes in that time, the loop ends. Set it longer than the slowest tool takes. Both this value and `MAX_WAIT_SECONDS`, the limit on a single wait, are the program's own choices and can be changed:

```python
MAX_WAIT_SECONDS = 600
MAX_IDLE_SECONDS = 1800
```